# Code review: handling idle events in a traced Managed Agents client

A pull request handles a Claude Managed Agents session with the Python SDK. The agent has a custom tool, `get_latest_version`, which the client runs locally. The submitted branch reads:

```python
elif event.type == "session.status_idle":
    done = True
    break
```

**Idle does not always mean finished.** When `event.stop_reason.type` is `requires_action`, the agent is waiting on your tool, and `event.stop_reason.event_ids` lists the pending `agent.custom_tool_use` events. Exit only on other stop reasons, such as `end_turn` or `retries_exhausted`.

**Return the output.** Send a `user.custom_tool_result` whose `custom_tool_use_id` is the ID of the `agent.custom_tool_use` event.

**Give the tool a span.** Neither the SDK nor the API executes this function, so it appears in OpenTelemetry only if you open a span. Reusing the SDK's attribute names lines it up with tool-runner spans in dashboards.

Suggested branch, where `pending` maps event IDs to stored `agent.custom_tool_use` events:

```python
elif event.type == "session.status_idle":
    if event.stop_reason.type != "requires_action":
        done = True
        break
    results = []
    for event_id in event.stop_reason.event_ids:
        call = pending.pop(event_id)
        with tracer.start_as_current_span(
            f"run_tool {call.name}",
            attributes={
                "gen_ai.operation.name": "execute_tool",
                "gen_ai.tool.name": call.name,
                "gen_ai.tool.call.id": call.id,
                "anthropic.session.id": session.id,
            },
        ):
            output = get_latest_version(**call.input)
        results.append({
            "type": "user.custom_tool_result",
            "custom_tool_use_id": call.id,
            "content": [{"type": "text", "text": output}],
        })
    client.beta.sessions.events.send(session.id, events=results, betas=BETAS)
    break  # reopen the stream for the next turn
```

**Add a parent.** Put session creation and the whole loop inside `with tracer.start_as_current_span("handle_ticket") as span:`, and call `span.set_attribute("anthropic.session.id", session.id)` after creating the session. Unparented calls each start a separate trace. Tracing is in beta, so expect that names may change between versions.